An 88-question exam on market mechanics, derivatives pricing, and risk and hedging, written for trading interns, also serves as a test for new AI models. Each model sat the whole exam five times per effort level, across settings from low to extra-high, with no tools available. It is one of several evals used by the global trading firm Optiver, as Anthropic describes in "How to evaluate new models."